When a macOS app is being integrated with Zoom's Meeting SDK, the default user interface flow should be made stable before anything else, and custom UI and advanced controls should then be added incrementally. This sequence comes from the first two items of practical guidance in the Meeting SDK macOS Guide, a document in the partner-built Zoom plugin for Claude that is hosted in the anthropics/knowledge-work-plugins GitHub repository.